A marketing-copy product uses an automated loop to improve its Claude prompt. The loop was told to raise the eval score, and it did, but each deliverable now costs noticeably more. The founder had wanted lower spend at the same quality.

An optimizer optimizes exactly what is registered in its objective. In one measured search, a quality-only climb raised cost per deliverable by 75%.

When the goal is cost subject to quality, three adoption gates are the objective, and a change is adopted only if all of them pass:

1. **Quality band:** the held-out score stays within a named band of the incumbent configuration.
2. **Cost margin:** the candidate is strictly cheaper beyond a registered margin, at the stated pricing basis.
3. **Mechanism:** the predicted cause appears in the measurements, such as fewer tool calls.

The founder writes these gates into the plan sign-off before round 1.